`registerAppTool`, from `@modelcontextprotocol/ext-apps/server`, registers an MCP App tool. For supersession, the pattern that keeps only the newest widget copy active in a Claude conversation, the handler returns the election key (`seq` and `createdAt`) in `structuredContent` alongside the normal tool output. This TypeScript example uses a per-process counter, which works for a demo; production servers should derive the key from something durable.

```ts
import { registerAppTool } from "@modelcontextprotocol/ext-apps/server";
import { z } from "zod";

let callSeq = 0;

registerAppTool(
  server,
  "show_cart",
  {
    title: "Show cart",
    description: "Render the user's shopping cart as an interactive widget.",
    inputSchema: { items: z.array(z.string()).optional() },
    _meta: { ui: { resourceUri: "ui://cart-demo/cart.html" } },
  },
  async ({ items }) => {
    const list = items ?? [];
    const seq = ++callSeq;
    const createdAt = Date.now();
    return {
      content: [{ type: "text", text: `Cart rendered with ${list.length} item(s).` }],
      structuredContent: { items: list, seq, createdAt },
    };
  },
);
```